**Q: When people talk about giving staff "access to AI," isn't that just which model they get?**

The model is only the first layer. Claude Academy's tutorial "Building AI-fluent organizations" describes access as a compounding stack of four layers:

- **Models** come first: which ones people can reach, and how capable they are.
- **Harnesses** are the scaffolding around a model, such as agents and tool permissions.
- **Surfaces** are where AI shows up, from a chat window to the tools people already work in.
- **Features** are what's switched on, such as memory, projects or connections to your organization's data.

Each layer complements the rest, so review all four when you assess what your staff can use.